A routine request to Claude Fable 5 sometimes draws more context gathering and deliberation than the job calls for. In other cases the model verifies its work very well, reasons in a sophisticated way, and delivers its most rigorous results. Both patterns are associated with the upper levels of effort, the model's main control over intelligence, latency, and cost.